An infrastructure team keeps its alerting service in Go and wants Claude to explain noisy server alerts in a sentence or two. The first step is a small program that sends a message and handles failure.

The Anthropic Go SDK connects it to Claude Platform. Its module path ends in `/v2`:

```bash
go get github.com/anthropics/anthropic-sdk-go/v2
```

`anthropic.NewClient()` builds the client. `client.Messages.New` calls the Messages API with a context and an `anthropic.MessageNewParams` value, and it returns a message and an error. Claude Opus 5.6 is `anthropic.ModelClaudeOpus5_6`.

```go
package main

import (
	"context"
	"fmt"
	"log"

	"github.com/anthropics/anthropic-sdk-go/v2"
)

func main() {
	client := anthropic.NewClient()
	hello := anthropic.NewTextBlock("Hello, Claude")
	params := anthropic.MessageNewParams{
		Model:     anthropic.ModelClaudeOpus5_6,
		MaxTokens: 1024,
		Messages:  []anthropic.MessageParam{anthropic.NewUserMessage(hello)},
	}
	message, err := client.Messages.New(context.TODO(), params)
	if err != nil {
		log.Fatal(err)
	}
	fmt.Println(message.Content)
}
```

The text block is wrapped in a user message, and the reply is read from `message.Content`.